The similar marks check is a step in the ip-legal `/clearance` skill, Anthropic's first-pass trademark triage in the claude-for-legal repository. Its purpose, in the skill's words, is to "find potentially confusingly similar prior marks," not to decide whether confusion is likely. The skill leaves that decision to the attorney, which fits its overall rule that it never concludes a mark is clear.